**Q: I'm reading through the data handling terms for programmatic tool calling out of curiosity. Which requests do they actually attach to?**

They attach to the Messages API endpoint, `/v1/messages`, when a request uses the `code_execution` tool. Programmatic tool calling depends on that tool, at version `code_execution_20260120` or later, because Claude's tool-calling code runs in the code execution container.

Two terms apply to that endpoint and tool combination. First, the feature is not eligible for zero data retention, as it is built on code execution containers that hold data for up to 30 days. Second, it is not eligible for HIPAA. `/v1/messages` with `code_execution` is the only applicable endpoint named for these terms.